The `customize` skill of the Legal Builder Hub plugin, part of Anthropic's claude-for-legal repository, tells Claude to flag the tension when a requested change would leave the profile internally inconsistent. It gives two examples. One is auto-update turned on while QA strictness, the setting for how `/skills-qa` flags candidate skills, is off. The other is a practice profile that doesn't match any installed plugin.